Adding `injectHosts`, `extract` or another mask field to a denied environment variable changes nothing in Claude Code; the field is accepted and then ignored, because mask fields act only on `mask` entries. Variable identifiers have their own format requirement. A letter or underscore comes first, and every character is a letter, digit or underscore, so a hyphen or a leading digit breaks the rule. That format applies to the `name` of each entry in the sandbox setting `sandbox.credentials.envVars`.